Food-truck owners who use a route-and-location planner report mixed results: some were offered an account when adding its Claude connector, and some weren't. The developer wants to know whether the device or the install path matters.

Both can. The **Continue with Claude** dialog box belongs to sign-up from your connector, part of the signing in with Claude beta. Before looking at individual cases, the developer confirms that Anthropic has turned the dialog box on. If that happened less than 2 hours ago, the step is to wait and try again.

After that, the place of connection explains some reports. Claude for iOS and Claude for Android display no dialog box. It also doesn't appear when a person adds a plugin, a bundle of connectors and tools, that includes this connector along with others. The dialog box can still appear later, during the plugin's setup.